**Keeping Microsoft Graph tokens away from an MCP server**

A bare scope name, with no URI in front, is treated by Microsoft Entra ID as belonging to Microsoft Graph. This matters once Claude Desktop omits the `resource` parameter for a managed MCP server, because a Graph token could then be handed to that server. To avoid it, open the app registration for the server's API, copy the Application ID URI from **Expose an API**, and append a slash and the scope name. Enter the result in the **Scope** field, for example `api://<api-app-id>/<scope-name> offline_access`.